**Q: I'm new to this. In the OpenShell quickstart for Claude Managed Agents I can either edit `policy.yaml` or run a policy update command. Which sandboxes does each one affect, and when?**

The two routes reach different sandboxes. `openshell policy update` changes network rules only, and it reaches only the one sandbox you name: within about ten seconds if that sandbox is running, or at its next start if it is stopped. The change survives stop and start.

An edit to any part of `policy.yaml` reaches new sandboxes only, which means new sessions. That is because `on-work.sh`, the quickstart's per-work-item script in `anthropics/claude-quickstarts`, reads the file when it creates a sandbox. After editing the file, create a new session to see the result.